**Letting an engineer register end customers with their own credential**

Before an engineer creates or manages Claude Platform user profiles (the `uprof_` records that identify end customers) with a credential that belongs to them personally, look at their standing in the organization that serves those customers. Ownership isn't necessary. Any one of these organization roles qualifies them: developer, admin, owner or primary owner. Their access token also needs the `workspace:developer` scope. Service account credentials follow a different role rule.